**Quick check: does MSApps Python LSP ship a skill, and does it cover import resolution?**

Yes to both. The MSApps Python LSP plugin in the Claude marketplace includes a skill named `python-lsp`, which carries a description telling Claude when to use it. That description begins, "Use this skill whenever Claude needs semantic intelligence on Python source", and then names five cases: type errors, import resolution, go-to-definition, find-references and hover type information. Import resolution is the second item on that list. The description also gives trigger phrases for the skill, and one of them is "Python LSP".